**Q: Finance asked why our provider invoice lists more model requests since we gave agents web access on self-hosted Claude Managed Agents. Any explanation?**

Page fetches are a likely cause. On self-hosted Claude Managed Agents, every fetch made with the `web_fetch` tool adds a model request, and your inference provider bills you for it. An agent that reads ten pages during a research task adds ten requests in this way. Since the provider runs the fetches, the charge comes from that provider. When you estimate costs for agents that browse, count the pages you expect them to fetch as additional billed requests.